**Which error codes should my MCP skills server return for a bad URI versus a crash?**

The MCP Skills extension (`io.modelcontextprotocol/skills`) uses two JSON-RPC error codes:

| Condition | Error |
| - | - |
| Unknown skill or file, or invalid directory URI | `-32602` (Invalid params) |
| Internal server failure | `-32603` (Internal error) |

A `skills/get` request for a URI that your server doesn't know returns `-32602`, and the host stops loading. The same code applies to an invalid directory URI. Don't confuse unknown with unlisted: a skill missing from `skills/list` may still exist, and servers MUST respond to `skills/get` for every skill they serve. Use `-32603` when the failure is inside the server.